An agent builder who wants Anthropic's Claude to handle particular specialized tasks can make that selection at their own discretion inside Microsoft's agent-building product. Anthropic's article of September 24, 2025 points to two features that allow it, multiagent systems and prompt tools, and both belong to Microsoft Copilot Studio.